The risk re-assessment check is a section of the briefing produced by `matter-briefing`, a skill in the litigation-legal plugin of Anthropic's claude-for-legal repository. The template calls it "A prompt, not an answer." It poses three questions. Does the `risk:` rating still feel right, or has the case moved? Does the `materiality:` category still match, given that new facts might push toward reserve or disclosure? And does the matter need a new stakeholder, for example the CISO after a discovery development?